**Five minutes of waiting for the RTMS webhook**

Five minutes (300000 ms) is the default time that a Zoom Real-Time Media Streams bot allows for the `meeting.rtms_started` webhook to arrive, in the RTMS bot example from the partner-built Zoom plugin for Claude. Meetings that may begin late are the reason to extend that window; a need to detect failure quickly is the reason to shorten it. The setting is `webhook_wait_timeout_ms`, which the example can load from an environment variable:

```javascript
webhook_wait_timeout_ms:
    parseInt(process.env.RTMS_WEBHOOK_WAIT_TIMEOUT_MS) || 300000
```